Two numbers defined the limits of Anthropic's batch processing for Claude at launch: 10,000 and 24. The first was the maximum number of queries a developer could place in one batch. The second was the number of hours within which a batch would finish, though Anthropic noted that many finished far sooner. Both figures come from the October 8, 2024 announcement of the Message Batches API.